Leads for a roofing contractor dropped by half, and the freelancer managing the ads is getting theories from everyone. The owner blames the budget, and the web developer blames the landing page.

The Claude marketplace plugin Adspirer Marketing Analytics & Attribution offers conversion-funnel diagnosis for this kind of problem, and its tool list includes `diagnose_funnel`. According to the listing, the diagnosis follows a fixed order: tracking → traffic → conversion → spend. The listing says "it stops at the first broken step instead of guessing."

Tracking is therefore examined first. If that step is broken, the diagnosis ends there and doesn't move on to traffic, conversion or spend. Spend, the owner's suspect, comes last and is reached only when the three earlier steps hold up. The plugin is read-only, so any fix happens elsewhere.